The address mcp.paidsync.ai is where Claude's link to a user's ad and analytics accounts goes when one particular Claude marketplace plugin is in use. Accounts on LinkedIn, Microsoft Advertising, Google Ads and other ad platforms, along with services like GA4 and Search Console, are reached by way of a connector pointed at that address. That connector is the PaidSync connector, brought by the PaidSync plugin.